**Q: Got `redacted_thinking` from Claude instead of the reasoning text. What happened?**

Claude's thinking process for that request was flagged by internal safety systems. Extended thinking normally returns a thinking block with readable reasoning, followed by a text block with the final response. Sometimes the reasoning gets flagged, and you then receive a `redacted_thinking` block instead of the raw thinking text. The actual thinking is still in there, held in encrypted form in the block's `data` field, so you can't read it. In the example from the Claude Academy course "Claude with Google Cloud's Vertex AI", the assistant message has the `redacted_thinking` block first and then a `text` block containing "A Guide to Recursion".